The container in a Claude Fable 5.1 vision setup holds the raw visual input, and that input can be images or videos. Still pictures go in as raw images, and when the task concerns video, the raw videos go in. The model runs as an agent with access to the container, which should also carry basic image-processing libraries such as PIL and OpenCV so that the model can analyze, crop, and visually verify iteratively.